An accounts clerk named Lucia follows a coworker's directions for building her own reusable invoice helper in Claude. She reaches the plugins page and opens the **Add** menu, but the entries she was told to expect are missing.

The entries are **Create with Claude** and **Create a plugin**, the two ways to make a plugin (a package of skills, commands, and connectors) from that menu in claude.ai or the Claude desktop app. If neither item appears, plugin creation isn't available on the account. Two parties can cause this. Her organization can turn plugin creation off, and her IT department can do the same through its configuration of the Claude desktop app. Those are the two places for Lucia to ask.